**A partial start on Docker Compose once the backup is loaded**

Only part of the stack should come up right after a self-hosted Claude Managed Agents database is restored on Docker Compose. First, handle a replaced server API key: the old one works again unless the `.env` of the release being started has the new one as `CMA_SERVER__API_KEY`. Open a terminal free of `ANTHROPIC_BASE_URL`, `ANTHROPIC_AUTH_TOKEN`, and `ANTHROPIC_API_KEY`, which Compose would hand to the server, and re-export `COMPOSE_FILE` if the stack was run with it. The service to start is `cma-server`, joined by its load balancer `lb` for stacks using `docker-compose.scale.yml`.